Keeping a Zoom Realtime Media Streams (RTMS) connection alive depends on one required reply: whenever `msg_type` 12 arrives, the client responds with `msg_type` 13. Skipping the response kills the connection. The zoom-rtms skill, which sits in the partner-built Zoom plugin of the GitHub repository anthropics/knowledge-work-plugins, lists this among its critical gotchas under the label "Heartbeat mandatory".